# Two agreements with the same name: BAAs and EFS on Amazon Bedrock

A Business Associate Agreement (BAA) affects Enterprise Frontier Safeguards (EFS) on Amazon Bedrock in two separate ways, and the counterparty decides which rule is in play. EFS on Bedrock is a beta, and both access and setup come through AWS rather than the Claude Console.

**A BAA with the cloud provider.** This agreement gives no permission to send protected health information (PHI) through EFS. Traffic that includes PHI stays off EFS on Bedrock whether or not the cloud provider has signed a BAA with your organization. The restriction is about what the traffic contains.

**A BAA with Anthropic.** This agreement affects the whole organization. A company that holds a BAA with Anthropic cannot currently use EFS on the Bedrock platform. The restriction is about who the customer is, and it is stated without reference to the content of any request.

| Situation | What is restricted | Result on Bedrock |
|---|---|---|
| Traffic includes PHI, no BAA with the cloud provider | That traffic | Do not use EFS for it |
| Traffic includes PHI, BAA with the cloud provider | That traffic | Do not use EFS for it |
| Company has a BAA with Anthropic | The organization | EFS is not currently available |

The first two rows have the same outcome, which is the point most easily missed. Because AWS is the party that grants EFS access on Bedrock, a reader might expect an agreement with the cloud provider to widen what EFS can carry. It does not. The third row uses the word "currently", so it describes availability for now, and it describes this platform specifically.